**A one-line cleanup from the terminal**

Luis runs a two-person startup and has an Anthropic API key in his shell. One test environment has outlived its purpose, and he would rather retire it from the terminal than write a program for a single call.

The Claude API's beta Archive Environment endpoint can be called with curl. With `ENVIRONMENT_ID` and `ANTHROPIC_API_KEY` set, he runs:

```bash
curl https://api.anthropic.com/v1/environments/$ENVIRONMENT_ID/archive \
    -X POST \
    -H 'Content-Length: 0' \
    -H 'anthropic-version: 2026-10-21' \
    -H 'anthropic-beta: managed-agents-2026-04-01' \
    -H "Authorization: Bearer $ANTHROPIC_API_KEY"
```

The environment's ID goes in the URL, the method is POST, and `Content-Length: 0` accompanies the empty body. The API key travels as a Bearer token. A 200 response returns the environment as a `BetaEnvironment` JSON object, with fields such as `id`, `name` and `config`. From then on, that environment cannot be used to create new sessions.